**The version field as a guard on IP allowlist writes**

An organization's IP allowlist is the set of address ranges from which requests are accepted while the allowlist is on. The Claude Admin API exposes it, in beta, at one path: `/v1/organizations/ip_allowlist`. `GET` returns the list and `POST` swaps in a complete new one. Because a `POST` is a replacement, every range missing from it is deleted, and one careless request can shut out both users and other systems.

Whole-list replacement carries a second risk: a caller may write a list built from an outdated read. The API handles this with `ip_ranges_version`, a string that identifies one particular list. A read supplies it, and the write must return it. In the Python SDK:

```python
client = anthropic.Anthropic()

current = client.beta.organization.ip_allowlist.retrieve()
wanted = list(current.ip_ranges) + ["2001:db8::/48"]

saved = client.beta.organization.ip_allowlist.update(
    ip_ranges=wanted,
    ip_ranges_version=current.ip_ranges_version,
)
print(saved.ip_ranges_version)
```

Neither argument of `update()` is optional, and each range must follow the allowlist's entry format. The write is all or nothing: no partial list is ever saved. On success, the response holds the new ranges and a new version. The ranges come back sorted as text, so `2001:db8::/48` lands between `198.51.100.0/24` and `203.0.113.0/24`.

A conflict needs two conditions together. The version sent must no longer match the stored list, and the request must be one that would change that list. The API then answers 409 and stores nothing. Recovery repeats the cycle from the top: call `retrieve()` again, apply the intended change to the fresh ranges, and send that result with the fresh version.